Create, edit and read are the three actions that end many tool names in one Claude marketplace plugin. Five prefixes appear with all three endings: `ai_server`, `apple_ads`, `business_profile`, `chatgpt_ads` and `google_ads`, which gives names such as `apple_ads_edit` and `google_ads_read`. The listed tools also include `google_analytics_create`, `google_analytics_read`, `linkedin_ads_create` and `linkedin_ads_edit`. The plugin that lists them is Opus Growth, which manages ad accounts through chat with AI.